**Q: MCP servers in Claude Code: anything for expiring OAuth tokens or headers that aren't fixed values?**

Claude Code addressed each of these in a separate 1.0.x release. Version 1.0.110 dealt with token expiry by making OAuth tokens for MCP refresh proactively, before they expire. Version 1.0.119 dealt with headers by adding support for dynamic headers for MCP servers, set up through the `headersHelper` configuration.

For proactive token refresh, 1.0.110 is the release that introduced it. For dynamic headers, the release is 1.0.119 and the configuration name to look for is `headersHelper`.